**We run B2B lead ads on LinkedIn and also sell on Amazon. What does the Windsor.ai paid media plugin report for those two?**

For LinkedIn Ads, Windsor.ai for Paid Media reports leads broken down four ways: by company, job title, seniority and industry. For Amazon Ads, it reports ACoS (advertising cost of sales), ROAS (return on ad spend), search terms and products. Both sets of reports are named in the plugin's listing in the Claude marketplace, and because the plugin works across platforms from one chat, you can ask about LinkedIn leads and Amazon results in the same conversation.